**Our MCP server was down for a bit this morning. It's healthy again, but a long-running session on self-hosted Claude Managed Agents still doesn't have its tools. Should I keep waiting?**

Waiting might not help. On a self-hosted Claude Managed Agents server, some failed MCP connections aren't retried. If the session's connection failed in one of those ways, its MCP tools can stay missing even though the MCP server has recovered.

You might need a new session to get the missing MCP tools back. Not every failed connection behaves this way, but an application that you move from the hosted service shouldn't count on an automatic retry, and it should be able to start a fresh session when tools don't return.